A teammate pastes test output for a Claude Code plugin into chat, and Ingrid, who approves releases, has to interpret it:

```text
CASE        WITH  W/OUT Δ      RUNS COST    NOTES
first-case  1.00  0.33  +0.67  6    $0.61
```

This is the summary table that `claude plugin eval` (Claude Code v2.1.269 or later) prints when a suite finishes. `CASE` names the test case. `WITH` is its score with the plugin loaded and `W/OUT` the score without it. A positive `Δ`, like +0.67 here, means the plugin raised the score. `RUNS` shows six, three with the plugin and three without, and `COST` is a list-price estimate of the model calls.

`NOTES` draws on the with-arm, the runs with the plugin loaded. It shows the explanation from the highest-weight failing grader (a pass/fail check), or the run's error.